A request to the Claude Code download server for the latest release should produce a version number. In PowerShell the check uses `curl.exe`, while other shells use `curl` with the same arguments:

```powershell
curl.exe -s https://downloads.claude.ai/claude-code-releases/latest
```

Anything other than a version number means `downloads.claude.ai` has to be allowed through the network filter or proxy before the update or install is retried. This is the procedure for the error `did not return a version` from `claude install` or `claude update`.